**Worked example: filling in the body of a Claude Tag Bundle**

A release team wants a Claude Tag Bundle, a named set of access that Claude can use in Slack, with a note on its purpose and a standing instruction for Claude. They send this body to the beta endpoint `POST /v1/organizations/claude_tag/bundles`:

```json
{
  "display_name": "Release team",
  "description": "  Access for the weekly release channel.  ",
  "instructions": "Name the release version at the start of each summary."
}
```

Of the three parameters, `display_name` is the one that cannot be omitted. "Release team" meets its rules: it is a single line, it is not blank, and it stays within 200 bytes of UTF-8. An existing Bundle with the same name would not block it.

The `description` tells what the Bundle is for and may take up to 2,000 bytes. The API strips white space at the start and the end, so the stored text is `Access for the weekly release channel.` Had the team sent null or a blank string, the Bundle would have no description.

The `instructions` value is addressed to Claude and may take up to 10,000 bytes. It is added to the instructions of every session that can use the Bundle, so the team wrote a rule that suits all of those sessions. Null or an empty string leaves the Bundle without instructions.

All three limits count UTF-8 bytes, so text with multi-byte characters reaches them in fewer characters.

After the call succeeds, the team has a Bundle that is not attached to anything and grants no access yet.